**Q: I already stream my Claude replies. How do I let Claude look things up online during a streamed request?**

Add the web search tool to the `tools` list of the same streaming Messages API request. The definition has three fields in this example: the type `web_search_20250305`, the name `web_search`, and `max_uses` set to 5. In the Python SDK it looks like this:

```python
client = anthropic.Anthropic()

with client.messages.stream(
    model="claude-opus-5-6",
    max_tokens=1024,
    tools=[{"type": "web_search_20250305", "name": "web_search", "max_uses": 5}],
    messages=[
        {"role": "user", "content": "What is the weather like in New York City today?"}
    ],
) as stream:
    for text in stream.text_stream:
        print(text, end="", flush=True)
```

The response still arrives incrementally as server-sent events. With that tool entry in place, the stream can also carry blocks for the search call and for its results.